**Q: Where does Claude Code save my `/remote-env` choice? It sticks in most of my repos, but one of them keeps using a different cloud environment.**

`/remote-env` writes your pick to the `remote.defaultEnvironmentId` key in your Claude Code user settings. From there it applies in every project on your machine until you change it. The exception is when the same key is set at a higher-precedence settings layer, such as a repo's project settings, so check that repo for its own `remote.defaultEnvironmentId` value.

The ID's form matters as well. A self-hosted environment ID looks like `ccpool_...` and follows a stricter rule about which settings layers Claude Code honors it from, so don't assume it behaves like an Anthropic-hosted environment's ID.